**Q: I've been buying for plants for twenty years. What actually goes into the request package that Claude for Manufacturing puts together for suppliers?**

The plugin's `supplier-quote-request` skill assembles an RFQ (request for quote) package with four kinds of content:

- the drawing and specification, at the verified current revision
- the demand picture: history, open demand and forecast volume
- the quality clause list, at its current revision
- commercial terms taken from the plant's standard

It also specifies how suppliers must answer. The package sets a response schedule and a mandated response format, and that format is what makes the returned bids comparable by construction. Anything the package lacks is listed as missing.